A travel agency disconnected an itinerary-writing app during its slow season and now wants to come back. The app's developer is about to write code that creates a brand-new record for every returning customer.

A new record isn't needed. The app uses Linked billing, the beta Claude Platform OAuth feature that lets a customer's Claude organization pay for the app's Claude API requests. When a connection ends with nothing replacing it, and the app still exists, the customer's profile reads **Unlinked** on the developer's User profiles page. The developer can look there to confirm the agency's state. The agency can then be linked again with that same profile. While it remains unlinked, requests billed to it are refused with `user_profile_billing_not_authorized`, typically starting within about 10 seconds of the ending, or can get a `401 authentication_error` if they use the ended connection's access token.